A concert-ticketing team wants to know which of Claude's scripts asked for each seat-sales query. Their workaround is an extra "origin" argument on the tool, which they hope gets filled in.

That argument is unnecessary. With programmatic tool calling on the Claude API, where Claude's code in a code execution container calls your tools, every such request already identifies its origin. The response holds a `tool_use` block with `id`, `name`, `input` and a `caller` object:

```json
{
  "type": "tool_use",
  "id": "toolu_abc123",
  "name": "query_database",
  "input": { "sql": "<sql>" },
  "caller": {
    "type": "code_execution_20260120",
    "tool_id": "srvtoolu_xyz789"
  }
}
```

`caller.type` names the code execution version, and `caller.tool_id` equals the `id` of the `server_tool_use` block that started the script. Matching those two values ties a query to its script. This applies to supported models such as `claude-opus-5-6`, using code execution `code_execution_20260120` or later.